**Organization administration features in Anthropic Java SDK 3.6.0, 3.11.0 and 3.13.0**

Three versions of the Anthropic Java SDK extended organization administration during November 2026. Version 3.6.0 (2026-11-05) added support for signing organization members out everywhere. Version 3.11.0 (2026-11-19) added Claude Code managed settings to the Admin API. Version 3.13.0 (2026-11-23) added External Storage, which arrived in the Admin API beta.